Without any change to its settings, a Claude Desktop installation reports crashes and product analytics to Anthropic. Neither prompts nor responses are included in what goes out. This applies to Claude Desktop on 3P as well, the third-party mode in which inference runs through a configured provider such as Amazon Bedrock or Microsoft Foundry. Together, the crash reports and the product analytics are called operational telemetry, which is on unless an organization disables it.